**The tool families of the Melon plugin for Claude, compared**

A tool is a named operation that a plugin offers to Claude. The Melon music plugin in the Claude marketplace lists 24 of them, and the prefix of each name sorts them into families of different sizes.

*Largest families, six tools each*

The `detail` family consists of:
- `detail_get_playlist_songs`
- `detail_get_content`
- `detail_get_artist_songs`
- `detail_get_artist_albums`
- `detail_get_musicstory`
- `detail_get_content_detail_url`

The `mymusic` family, which concerns the user's personal data, consists of:
- `mymusic_get_recent_content`
- `mymusic_get_playlists`
- `mymusic_get_most_listened_songs`
- `mymusic_get_liked_list`
- `mymusic_get_fan_artists_with_temperature`
- `mymusic_get_my_fan_artist_temperature_history`

*Middle families, three tools each*

Genre is covered by `genre_get_main_genres`, `genre_get_sub_genres` and `genre_get_content`. Search is covered by `search_content`, `search_get_suggestions` and `search_musicstories`.

*Smallest groups*

The `recomm` prefix marks a pair of recommendation tools, `recomm_dj_mallang_songs` and `recomm_similar_songs`. Four other prefixes appear only once, in `chart_get`, `newest_get_content`, `player_play_content` and `playlist_get_recommended`.

Half of Melon's tools therefore belong to just two families, `detail` and `mymusic`, which account for 12 of the 24. Genre and search add six, the recommendation pair adds two, and the four single tools complete the total. Most names contain the verb `get`. The five exceptions are `player_play_content`, `search_content`, `search_musicstories` and the two `recomm` tools.